Clearing a Slack workspace's Claude Tag settings through Terraform takes an apply with an empty settings object, and that apply has to come before the resource is removed:

```terraform
settings = {}
```

The order matters because a destroy only drops the entry from Terraform state and leaves the workspace unchanged in the API. The Anthropic Terraform provider documents this two-step removal for its `anthropic_beta_claude_tag_slack_workspace` resource.